`$interval` is a variable that the tres-rollup-review skill, in the TRES Finance plugin for Claude Code, tells Claude always to pass to the `subTransactionRollupRulePreview` query. Its value is the candidate rule's interval, `DAY` or `MONTH`.

```graphql
subTransactionRollupRulePreview(rule: $rule, startDate: $startDate, endDate: $endDate, interval: $interval)
```

It governs how the boundary of the eligibility window is normalized, so a MONTH rule and a DAY rule over the same data can return different counts. By contrast, `startDate` and `endDate` are optional `YYYY-MM-DD` values, left out to cover the rule's full unbounded range.